Sometimes you want to let Claude go ahead with one specific Drive change while still being consulted about the next one. When the approval request from the Google Drive connector appears, read what Claude intends to do. The choice that approves just the change in front of you, leaving Claude to ask again on the following occasion, is **Allow once**.